**Request, sign, apply: replacing a certificate with no scheduled job**

Expiry is approaching on an MCP tunnel (Claude Platform, research preview) that was Helm-installed without programmatic access, so no renewal job will step in. Create a signing request from the current key, sign it with the original CA, which must not be regenerated, and push the result to the cluster. Work from the retained `mcp-tunnel/` folder.

```bash
export TUNNEL_DOMAIN=YOUR_TUNNEL_DOMAIN_HERE
openssl req -new -key data/tls.key -out /tmp/server.csr \
  -subj "/CN=${TUNNEL_DOMAIN}"
openssl x509 -req -in /tmp/server.csr \
  -CA data/ca.crt -CAkey data/ca.key -CAcreateserial \
  -out data/tls.crt -days 90 -extfile data/tls.ext
kubectl -n mcp-tunnel create secret generic mcp-tunnel-cert \
  --from-file=tls.crt=data/tls.crt --from-file=tls.key=data/tls.key \
  --dry-run=client -o yaml | kubectl apply -f -
```

The final command updates the `mcp-tunnel-cert` Secret.